Passing `organization_id` extends personal plugin file downloads across organizations in the Claude Enterprise Plugins API. A key with `read:org_audit` or `read:compliance_org_data` that is bound to the parent organization can name any organization under that parent, provided it has access to the API, and download the files of plugins in its members' personal marketplaces. The Compliance API Activity Feed can record these downloads, with no guarantee that it does.